A vice president at a project management startup, Amara, is asked to step in on a troubled account. Before she replies, she needs to know what the customer was last told, what they are waiting for, and how much the problem is costing.

Two sections of the escalation brief template in the customer-escalation skill of Anthropic's customer-support plugin answer her. Customer Communication records the last update to the customer (the date and what was communicated), what the customer expects and by when, and the escalation risk, meaning whether they will escalate further if the issue is not resolved by a given point. Impact records the customers affected, the workflow impact (what they can't do), revenue at risk if applicable, and time in queue. Her support lead generates the brief with `/customer-escalation` plus the issue and account name.